**I carefully subtract used tokens from `task_budget.remaining` before each call, and I send full history every time. Claude keeps wrapping up early. Why?**

That combination causes it. With task budgets, a Claude API beta (header `task-budgets-2026-03-13`), the server already gives the model a countdown based on tokens processed in the current agentic loop. The optional `remaining` field carries a budget remainder over from a prior request. Lowering `remaining` while also resending the whole history under-reports the budget to the model.

The countdown then falls faster than it should, and a supported model such as `claude-opus-5-6` finishes sooner than the real budget requires. Stop trying to mirror the countdown in your client. Choose a generous `total` and let the model regulate itself against the server's countdown.